Before writing any code for a museum audio-guide app, a solo developer wants to see whether Claude can turn dry catalog entries into lively two-minute scripts. He has no project set up yet and would rather experiment in a browser tab.

The playground in the Claude Console fits that step. Found at `platform.claude.com/playground`, it lets him try the Claude API in his browser first, so he can test the catalog idea before building an integration.

When he moves on to calling the Claude API from his app's backend, he needs two things. The first is a Claude Console account, at `https://platform.claude.com/`. The second is a way to authenticate, such as signing in with the CLI by running `ant auth login` on his own computer, or using a Developer API key.